Suppose your model gateway knows a model as `team-default`, while agents on your self-hosted Claude Managed Agents server ask for it under a different ID. The server needs an entry pairing the two, and one for each other model ID that agents can name. Write the gateway's side in quotation marks, as `"team-default"`, just as you quote values in `inference.headers`. These pairs make up `inference.gateway.model_map`. The `gateway` provider requires it, and it is a file-only setting that no environment variable can supply.